Substantial equivalence to a predicate device, the comparison device in a 510(k) case, is argued on three grounds in a generated protocol: intended use, technological characteristics such as materials, design and energy source, and performance data, each shown to be similar. Key differences are stated too, with a justification that safety and effectiveness are unaffected, and each predicate is identified by name, manufacturer and K-number (its 510(k) number). This content is required only for 510(k)-pathway devices, under Step 3 of Anthropic's clinical-trial-protocol skill in the anthropics/healthcare GitHub repository.